A `user.interrupt` event is accepted and then ignored when a Claude Managed Agents session is paused at its session budget, meaning that all of its threads are paused at the spend cap. The event never shows up in the session's event list, and the session's state stays exactly as it was. To get the work moving again, the developer raises or removes the budget.